**I copied an ID out of a classic project's URL, called the Claude Admin API to tag it, and got a bare 400 with no `error_code`. What causes that?**

The copied ID is a likely cause. In the project tags beta (beta header `ce-project-tags-2026-10-09`), an ID that lacks a prefix the endpoint expects returns a `400` error, and the ID in a classic project's URL is one example of that.

If the ID is fine, a `400` with no error code has these other possible causes:

* The request body is malformed.
* A query parameter is malformed.
* The request breaks the limit on tag keys in a request.
* The request breaks the limit on tags on a project.